A project manager at a furniture retailer is tired of search recommendations like "improve the site" that nobody can schedule. She needs tasks her team can put straight onto its board.

The `/seo-audit` skill in Anthropic's marketing plugin, found in the anthropics/knowledge-work-plugins repository, aims at a prioritized action plan a marketer can execute immediately, and it sets a fixed shape for every item. Claude includes four things for each action: what to do, stated specifically and concretely; the expected impact, rated high, medium or low; an effort estimate; and dependencies, if there are any.

This applies to both halves of the plan, the Quick Wins for this week and the Strategic Investments for the quarter. The manager can weigh impact against effort when choosing tasks and use the dependencies to decide their order.